A podcast network's tooling team links each bug ticket to "the" Claude Code conversation that fixed it, using a single ID column. Many linked transcripts start halfway through the fix.

The transcripts are local sessions (conversations on users' machines) from the Claude Enterprise Compliance API, and one local session corresponds to one client session ID. Opening a new conversation in the client starts a new session record. So does clearing the context. A developer who clears context partway through a bug leaves the work spread across two records. In Claude Science, a conversation that continues across some app updates also appears as two sessions. This behavior is expected.

The ticket should hold a list of session IDs. To suggest candidates, the tool can gather sessions with the same `user.id` and nearby timestamps on its own side, since the local list has no user filter.